After a routine gem upgrade, Tomasz, a site reliability engineer, noticed new entries for Claude requests in his tracing dashboard. Nobody on the team had written code to record them.

The entries came from the Anthropic Ruby SDK. Version 1.79.0, released on 2026-10-14, added native OpenTelemetry tracing. If an app registers a global tracer provider, the SDK creates spans with that provider after the upgrade, and those spans are exported with the rest of the app's traces. Requests also get trace context headers from the global propagator.

If Tomasz wants Claude calls to appear next to his other traces, he can leave things as they are. To turn tracing off, he can pass `open_telemetry: false` to the client or set an environment variable:

```sh
export ANTHROPIC_OPEN_TELEMETRY=false
```

Either option disables it.